**Questions and answers on how amendment-history prepares a contract**

These answers concern the amendment-history skill in the `commercial-legal` plugin of Anthropic's claude-for-legal repository, which reviews a base agreement alongside its amendments.

*Will Claude ask whether I want a summary or a trace?*
The skill says to detect that from the request. Only a genuinely ambiguous request prompts a question, and then just one: a summary of all changes, or a trace of a provision like indemnity, liability or termination.

*How is the sequence established?*
Order is always settled before content is read. Execution dates from metadata take priority. Without them, Claude looks to the header or recitals ("This Amendment, dated as of..."), and uses an amendment's reference to the agreement it modifies to confirm the chain.

*How would I learn of a doubt about order?*
Where order was inferred and not confirmed, a note at the top of the output names the specific document in question. It appears only where there is uncertainty.

*Can it fetch documents itself?*
Both integrations are marked "coming soon". The CLM one is described as searching by counterparty name or agreement title and ordering by execution dates in record metadata. The document repository one would search by counterparty name or filename for patterns such as "Amendment", "Addendum" or "First Amendment", sorting by file date or filename numbering.

*Does it track matters?*
It checks `## Matter workspaces` in the practice-level CLAUDE.md. Disabled is the in-house default and means practice-level context. When enabled, Claude asks for a matter if none is active (`/commercial-legal:matter-workspace switch <slug>` sets one), loads its `matter.md`, writes to `~/.claude/plugins/config/claude-for-legal/commercial-legal/matters/<matter-slug>/`, and leaves other matters' files unread unless `Cross-matter context` is `on`.